The "WebSockets vs Webhooks Guardrail" closes the WebSockets runbook in the Zoom plugin, a partner-built Claude plugin in the anthropics/knowledge-work-plugins GitHub repository. It compares two ways of receiving Zoom events. Webhook delivery, it says, may be simpler to operate if the use case does not need persistent low-latency delivery. WebSockets are the choice when the developer can own connection lifecycle monitoring and reconnect behavior.